**Q: MCP Inspector: is the Network log capped? Any limit on how much a skills verification reads?**

Both are capped, and each server's catalog entry can change the caps. `maxFetchRequests` sets how many HTTP requests the Network log keeps for that server. It defaults to `1000`, and `0` means unlimited.

A skills verification run has two limits. `skillCatalogMaxSkills` is the most skills read in one run (default `256`), and `skillCatalogMaxBytes` is the most bytes read across all skills in one run (default `67108864`, which is 64 MiB). Both must be positive integers, so the `0` that lifts the Network log cap is not valid for them.

```json
"maxFetchRequests": 0,
"skillCatalogMaxSkills": 512
```